Planning next year's upkeep, a furniture-repair marketplace's platform lead wants to know which parts of the Kubernetes deployment linking claude.ai to a private quoting server will handle certificates, and which chores land on people.

For an MCP tunnel in Claude Enterprise installed with Helm, the answer follows the certificate option. The setup component is the part of the stack that can create certificates for the stack's proxy.

- **Setup token:** the install runs the setup component first. This option uses the tunnel certificate API, which is in beta.
- **Your own CA:** you create the certificate authority (CA) and give it to the setup component.
- **Your own server certificate:** the deployment has no setup component and no renewal job.

The marketplace picked the third option, so nothing in the cluster will refresh that certificate. The lead assigns a person to renew it before its expiry date.